The first item in `response.content` is not always the answer, since thinking blocks come ahead of it in a Claude Messages API response. A Python SDK program that requested `thinking={"type": "adaptive", "display": "summarized"}` from `claude-opus-5-6` should loop over every block and branch on its kind. The reasoning summary sits in `block.thinking` and the answer in `block.text`. The branching is a `match` statement on `block.type`:

```python
for block in response.content:
    match block.type:
        case "thinking":
            print("Reasoning summary:", block.thinking)
        case "text":
            print("Reply:", block.text)
```